**Querying security posture in a Reco tenant from Claude**

Posture issues, checks, entities, issue comments and score history each have a matching tool that Claude can use against a Reco tenant. Issues map to `list_posture_issues` and their comments to `list_posture_issues_comments`. Checks and entities use `list_posture_checks` and `list_posture_entities`, and score history uses `list_posture_score_history`. Together they make up the five posture tools shown for the Reco connector in the Claude marketplace, served by Reco's MCP (Model Context Protocol) server.